The "All models" table in Anthropic's documentation gives the maximum number of tokens that each Claude model can output. It is the place to check when batching content moderation, a technique in which several user messages are assessed in one Claude API call. A batch can produce a longer response, so the `max_tokens` parameter might need to be increased to accommodate it. Anthropic's Python batch example, which uses `claude-haiku-4-5-20251001`, sets `max_tokens=2048`. Before picking a different value, a developer can look up the output maximum of the chosen model in that table.